**Q: Is there a way in the Anthropic Ruby SDK to list only the workspaces for particular user profiles? What else came with it?**

Yes. Anthropic Ruby SDK 2.18.0, released 2026-12-07, added a `user_profile_ids` filter to list workspaces.

Three other small additions shipped in that version. Organization skills analytics gained `plugin_id`. Workspaces gained the `storage_capacity_reached` error code, which is worth adding to any workspace error handling you maintain. The eligibility list methods on beta user profiles (list, retrieve and download), which were themselves new in 2.18.0, got typed errors. Upgrade anthropic-sdk-ruby to 2.18.0 or later to use any of these.